**Q: Which switches does an Owner flip so people in a CMEK organization can run Claude Science code on their own machines and over SSH?**

With customer-managed encryption keys (CMEK), it takes two steps:

1. In **Organization settings > Claude Science**, turn on **Members' computers**. It's off by default in these organizations.
2. For SSH, leave **SSH** on, and turn on **Desktop** in **Organization settings > Claude Code**. **Desktop** also applies outside Claude Science.

This isn't possible if the key covers only some workspaces. If your organization keeps **Chat and Cowork unified** off or has zero data retention for Claude Code, set up Claude Science in Cowork first. Members must send their messages from the Claude desktop app for code to run on these machines.